Does it matter who manages the Google Cloud offering when picking a model for a browser or desktop agent? For model support in the beta browser and computer use SDK toolsets (Python and TypeScript), it does not. Claude Opus 5.6 or Claude Mythos 5.2, for example, is listed under either arrangement through the Messages API. Claude Models on Google Cloud (Google managed) and Claude Models on Google Cloud (Anthropic managed) both carry the same 14-model list as the Claude API.